**The finding that stops a submission**

Gabriel has an hour before he leaves for the day and a validation report with several findings on his bike-shop inventory plugin. He wants to know which one actually keeps him from sending the plugin in.

In the Claude plugin directory's developer portal, selecting **Validate** produces a report in which each finding has a result. A finding with the Blocks result is marked **Blocking**, and Gabriel can't submit the plugin until he fixes that problem and validates again. A folder with no `.claude-plugin/plugin.json` manifest, titled **No plugin.json** in the report, is one example.

He starts with every finding marked **Blocking**, pushes the fixes, and selects **Re-validate** on the **Source** step of the same form. Pushing alone isn't enough, because the report covers only the commit that validation read.